**An administrator has blocked adding plugin folders mid-session**

Managed settings can stop a TypeScript Agent SDK application from loading extra plugin folders into a running session. The sign is a rejection from `reloadPlugins()`, called with `addPlugins` (Agent SDK v0.3.301 or later, Claude Code v2.1.301 or later), whose message reads `reload_plugins add_plugins is disabled by managed settings (disableSideloadFlags)`. Existing plugins stay loaded. The remedy lies with the administrator who controls the managed settings: they need to remove `disableSideloadFlags`, after which the folders are passed in `addPlugins` again.